**Retirement commitments on "Model deprecations"**

In the Claude Platform documentation, "Model deprecations" serves as the record of Anthropic's retirement commitments for Claude models. The page, found at https://platform.claude.com/docs/en/about-claude/model-deprecations, holds these commitments for every Claude model, together with each model's lifecycle status. Claude Mythos 5.1 shows what a commitment looks like. The model was released on September 1, 2026, and its retirement is set for not sooner than September 1, 2027. That wording names the earliest date on which the model can be retired, not a fixed retirement day.